A technology director at a wealth management firm keeps an inventory of the outside code that her team uses. An engineer wants to adapt Anthropic's finance agents, and she needs to record the terms under which they are published.

The anthropics/financial-services repository on GitHub, titled Claude for Financial Services, is licensed under the Apache License 2.0, so that is the entry for her inventory. The repository holds reference agents, skills and data connectors for investment banking, equity research, private equity and wealth management, and it describes them as reference templates that get better when tuned to how a firm works.

The data providers are a separate matter. The repository's connectors are MCP servers, and it notes that MCP access may require a subscription or API key from the provider.